Claude Sonnet 5 (`anthropic.claude-sonnet-5`) and Claude Haiku 4.5 (`anthropic.claude-haiku-4-5`) are the open-access members of the Sonnet and Haiku families on Amazon Bedrock's `bedrock-mantle` endpoint, so all Amazon Bedrock customers can use them. Each family has a second model on the same endpoint: Claude Sonnet 5.5 (`anthropic.claude-sonnet-5-5`) and Claude Haiku 5.5 (`anthropic.claude-haiku-5-5`). For that pair, the access criteria are found on the Amazon Bedrock model access page in the AWS console.